**Design note: scoping an audit collector while the parent organization's Compliance API is off**

*Context.* Our Claude Console organization is linked to a Claude Enterprise parent and has Enterprise Frontier Safeguards (EFS). Our own Compliance API is on, and the parent's is off. We want a collector that pulls whatever is available.

*In scope.* With a credential restricted to our organization, these calls work:

- `GET /v1/compliance/activities` for the Activity Feed, which includes Access Transparency events
- the `/v1/compliance/transparency_log/` endpoints
- the `/v1/compliance/review/cases` and `/v1/compliance/review/notices` endpoints for Safety Cases and Safety Notices
- `GET /v1/compliance/review/items/{item_id}` for flagged messages, which is read with an access token instead of a key

*Out of scope.* All other endpoints fail for now, among them users, groups, roles, chats, files and projects. The failure takes two forms. A Console Admin API key receives a 403, since it can never hold those scopes. A properly scoped key receives a 400, "Compliance API not enabled". The collector should not schedule these calls.

*Known gap.* Member sign-ins and group changes belong to the parent organization, so they go unrecorded in this state. Reports built on the feed must not present their absence as inactivity.

*Future change.* Should the parent enable its Compliance API, every linked organization starts being recorded. A parent-organization key could then read our activities, earlier ones included.

*State handling.* The collector stores its pagination cursor between runs. A cursor is tied to the organization and has no tie to the key, so replacing the collector's key does not force a restart from the beginning.